The primary thread is the only thread that the terminal view of `ant beta:sessions connect` follows in a multiagent Claude Managed Agents session. It does include the messages passed between the coordinator and its subagents, so that exchange is visible in the terminal. Adding `--web` to this command of Anthropic's `ant` CLI opens the browser viewer, which follows every thread of the session.